Suppose a recruiter asks Claude in Chrome to open messages from applicants, and she wonders whether anything inspects a message before Claude acts on what it says. Anthropic's probes do. Web content reaches Claude through tool results: to read a page or open an email, the model makes a tool call, and the result carries the content back. Anthropic trains probes to scan those results for potential prompt injections, which are malicious instructions hidden in the content. When a probe detects a likely attack, Claude is warned to treat that content with suspicion and, if needed, to check with the user before taking an action. Anthropic first deployed these probes with Claude Opus 4.5 and, as of August 2026, had since expanded the types of attacks they cover.